# Decision Guide: Which Zoom Limit Did the Request Hit?

Several different Zoom limits can block a request. This guide follows the rate-limits reference in the Zoom Plugin, a partner-built Claude plugin in Anthropic's knowledge-work-plugins repository.

**Is the message "You have reached the maximum per-second rate limit for this API. Try again later."?** The request, rejected with code 429, exceeded a per-second limit. The HTTP 429 Too Many Requests response includes `X-RateLimit-Reset`, which gives the reset time as a Unix timestamp, such as `1705312800`. The same header accompanies a per-minute limit.

**Is the message "You have reached the maximum daily rate limit for this API. Refer to the response header for details on when you can make another request."?** The code is again 429, but the daily allowance is spent. The header to read is `Retry-After`, an ISO8601 datetime such as `2025-01-20T00:00:00Z`.

**Does the 429 message resemble "Too many concurrent requests. A request to disassociate this user has already been made."?** This is a lock-key limit, Zoom's restriction on concurrent operations on user resources. Only one DELETE on a given userId may run at a time, and a POST to `/v2/users` holds off GET, PATCH, PUT and DELETE until it is complete.

**Has one host created or updated many meetings today?** Each user has 100 meeting or webinar create and update operations per day. The count spans every Meeting/Webinar ID that the user hosts and starts over at 00:00 UTC.

**Is the same registrant being handled repeatedly?** A registrant can be added 3 times per day and have a status update 10 times per day. Both allowances renew at 00:00 UTC.